The shared file `command-center.md` in the Claude for Manufacturing plugin was written to settle a contradiction. Skills had been describing their output with phrases such as "updates open corrective actions," "updates the maintenance panel" and "attaches the NCR and the 8D." Taken literally, each of those is a write into an external system. The plugin's binding rule in `artifact-style.md` makes Microsoft 365 read-only by default, so both statements could not be true. The rule wins, because it is the platform constraint rather than a preference.